When an Agent Skill's main instructions grow past 500 lines, the recommended fix is to move material into separate files. A BigQuery Skill, for instance, can keep an overview in its main file and put revenue metrics in `reference/finance.md` and pipeline data in `reference/sales.md`, so that Claude loads only what a request calls for. This approach is called progressive disclosure, and it keeps the `SKILL.md` body under the 500-line budget advised for optimal performance.